**Local MCP servers ignored in Claude Desktop under Claude for Government**

A member who has added a local MCP server in Claude Desktop, by opening **Settings** and then **Developer**, may find that the app ignores it. In Claude for Government this is the default behavior, and it extends to connectors that were added there earlier. Members can add such connectors only after an administrator enables them in the admin portal. The switch to turn on is **Let members add their own connectors**, listed under Integrations on the **Config** page.